Claude Platform on AWS, the Claude API that Anthropic operates with AWS authentication, IAM access control, and AWS Marketplace billing, can also be used in the **Code** tab of the Claude Desktop app. The route for that is a deployment of Claude Desktop on 3P with Claude Platform on AWS, which has its own guide titled "Deploy Claude Desktop on 3P with Claude Platform on AWS".